A restaurant ordering agent has a home-made tool called `wait` that puts an order on hold. After the developer adds desktop control for the till software, orders get held whenever the agent merely pauses for a window to load. Her router looks only at the tool's name.

Calls to Claude's computer use toolset, `computer_toolset_20260801`, should be dispatched on the pair (`toolset_name`, `name`). The `toolset_name` field is what marks a block as a computer action:

```json
{
  "type": "tool_use",
  "id": "toolu_01Yc5h8UmZ2xNv4qA7bP9fRd",
  "name": "wait",
  "toolset_name": "computer",
  "input": { "duration": 3 }
}
```

Name-only routing is fragile for two reasons. A custom tool in the same request can share a name with one of the toolset's member tools, as hers does, and a later toolset version can add members. Her router should send a block to the desktop only when it carries `"toolset_name": "computer"`.